A newly hired data scientist needs the same Claude access as the rest of the analytics team. The HR systems administrator opens the role, searches for a place to type the new hire's name, and finds none.

That field doesn't exist, because custom roles on the Claude Enterprise plan are assigned to groups, not directly to individual members. The new hire gets the role by belonging to a group that has it, with their own role set to "Custom."

There are two ways to connect a role and a group. In Organization settings > Roles, the administrator clicks the role, selects one or more groups in the groups selector, and clicks "Save role." Alternatively, the role can be assigned while creating or editing a group in Organization settings > Groups. For access meant for just one person, the route still runs through a group.